**Finding out why a cached Claude Code plugin has no `node_modules`**

Suppose an enabled plugin's cached copy contains a lockfile and a `package.json` with runtime dependencies, yet the `node_modules` directory is absent. You need to know whether Claude Code's automatic dependency install stopped before finishing or whether it can't run for that plugin at all. Claude Code tells you which in a note attached to the plugin. To read it, open `/plugin` inside a session, or run this in your shell:

```bash
claude plugin list
```